**Code review: a redirect handler for Claude Platform OAuth linked billing (beta), in Python**

The submitted function handles the query parameters on the app's redirect URI:

```python
def message_for(params):
    if params.get("error") == "access_denied":
        return "You declined the request."
    return None
```

**Comment 1.** The message blames the person wrongly. `access_denied` with `the user declined the request` also arrives when no organization could be offered or when the app is misconfigured. Check the app's settings first. The message should say that linking didn't complete and ask about the signed-in Claude account and the person's role in the organization.

**Comment 2.** The description `the request cannot be approved for this organization` needs its own branch, since the fix is to select another organization.

**Comment 3.** `user_profile_already_linked` is missing. The pushed authorization request succeeds regardless, so no earlier check catches it. It can arrive here with `state`, or from the token endpoint during the code exchange if the connection was made after the approval. When the cause is an organization already connected through another profile, `auth.claude.com` has already asked the person to contact us with this code.

```python
def message_for(params):
    error = params.get("error")
    desc = params.get("error_description", "")
    if error == "access_denied":
        if desc == "the request cannot be approved for this organization":
            return "Please select another organization."
        return ("Linking didn't complete. Check your Claude account "
                "and your role in the organization.")
    if error == "user_profile_already_linked":
        return "Linking didn't complete. Code: user_profile_already_linked."
    return None
```

**Comment 4.** The `access_denied` redirect carries our `state` value as well. Any retry after it must send the person to approve with a new pushed authorization request.